**My daughter just started university, and honestly I worry that a course about AI will just teach her to let it write her essays. What does Anthropic's student course say about that?**

The Claude Academy course AI Fluency for students teaches a different role for AI. Students learn to treat it as a thinking partner that enhances their learning and career development, not as a replacement for their own critical thinking and creativity. One of the listed outcomes addresses your concern directly: by the end, a student should be able to distinguish between using AI to do work for them and using AI to genuinely learn. The practical applications in academic work are aimed at understanding concepts more deeply.